**`q` or `prompt`? Which one fills the text box in a Claude Code mobile link?**

Either works. In a `https://claude.ai/code/new` link, which opens the new Claude Code session page in the Claude app for iOS or Android, `q` carries the text for the prompt box, and `prompt` is accepted as an alias for it. These two links supply the same text:

```text
https://claude.ai/code/new?q=Fix%20the%20failing%20test
https://claude.ai/code/new?prompt=Fix%20the%20failing%20test
```

Whichever name you pick, URL-encode the text and write spaces as `%20`, not `+`. The person who opens the link finds the text waiting in the box and can review it before sending.